The `allow` attribute on the example agent iframe in the zoom-cobrowse-sdk skill lists five features: autoplay, camera, microphone, display-capture and geolocation, each followed by `*`. That iframe is the element that loads the Zoom agent portal in a Zoom Cobrowse SDK integration. The skill belongs to the partner-built Zoom plugin in the GitHub repository anthropics/knowledge-work-plugins.

```html
<iframe 
  id="agent-iframe"
  width="1024" 
  height="768"
  allow="autoplay *; camera *; microphone *; display-capture *; geolocation *;"
></iframe>
```